AccuWeather®, a weather plugin for Claude in the Claude marketplace, includes features for monitoring current and upcoming conditions. Its listing names MinuteCast®, RealFeel®, RealFeel Shade™ Temperature and live radar among them, and says people can use these features to follow the weather wherever they are.